**As org admin on Claude Platform, do I need to grant myself a role in a workspace before I can make keys there? Any key type that's off limits to me?**

No on both counts. Organization admins hold the Workspace Admin role in every workspace, and all four kinds of Developer API key are open to them:

- **Service account keys:** only organization admins can create these.
- **Personal keys scoped to the organization:** organization admins and organization developers can create these.
- **Personal keys scoped to one workspace:** your Workspace Admin role covers these in any workspace.
- **Workspace keys (legacy):** the same role covers these, though new integrations should use a personal or service account key.

Key creation can also be switched off on the Claude Console's Security page, which organization admins control.